**Limits of the auto mode classifier**

Auto mode's classifier, which reviews each Claude Code tool call before it runs, can err in two directions, according to Anthropic. It may still allow some risky actions, for example if user intent is ambiguous, or if Claude doesn't have enough context about the environment to know an action might create additional risk. It may also occasionally block benign actions. Anthropic stated these limits on March 24, 2026, when auto mode worked with Claude Sonnet 4.6 and Opus 4.6.